**Design note: Linked billing in a product that resells Claude API access**

*Context.* Our organization resells API access and is adopting Linked billing, a beta feature of Claude Platform OAuth apps. A customer approves our app, a connection forms between their Claude organization and one of our user profiles, and we can then bill Claude API requests to them. We currently hold a user profile for each person, and some of those people share an employer.

*Decision 1: one linked profile per customer.* Each Claude organization accepts a link from just one profile. Following Anthropic's recommendation, we add a separate profile for the customer's organization and link it, instead of picking one employee's profile.

*Decision 2: set the access type at creation.* As a reseller, we include this field in the request that creates the customer's profile:

```json
"access_type": "passthrough"
```

Omitting the field would produce an `application` profile.

*Decision 3: redirect only after a successful start.* The approval flow begins with a pushed authorization request from our back end. If it fails, the browser is not redirected to the approval page.

*Decision 4: keep our own record of the payer.* A billed request that succeeds returns an ordinary response with no indication of which organization paid. Every request that goes out with `bill_to: "user_profile"` is written to our logs when we send it. Requests that include `billing_policy`, the object that holds `bill_to`, also need the beta header `user-profiles-billing-2026-10-01`.